**Advisors in Claude Managed Agents and Claude Fable 5.2**

An advisor on a Claude Managed Agents agent is a second model that the agent consults, and it has its own `model` value. It is held to the model requirements of the advisor tool (beta), under which a Claude Fable 5.2 executor takes only Claude Fable 5.2 or Claude Mythos 5.2 as its advisor. When the agent's model changes to Claude Fable 5.2, set the advisor's `model` to `claude-fable-5-2` or `claude-mythos-5-2` as part of the same migration.